**What really separates Anthropic's Agent Skills from ones I upload myself?** *I'm trying to work out whether my own would run somewhere different or more limited.*

They run in the same place. Agent Skills on the Claude API have two sources: pre-built Anthropic Skills, and custom Skills that a developer uploads. Both kinds require the code execution tool, both are declared with the same `container` structure in a Messages API request, and both use an identical execution environment.

Origin and management are the only differences. Anthropic builds and maintains its own Skills, which carry the `type` value `anthropic`. You upload and manage yours through the Skills API, and they carry the `type` value `custom`.